Three setups lead to quicker token generation from Claude, and each one places the choice somewhere else. A direct Messages API call carries `speed: "fast"` as a request parameter. An agent in Managed Agents carries `speed: "fast"` inside its model object. On Microsoft Foundry, no `speed` value is sent at all, because the deployment sets the speed, so the request targets a deployment of the fast mode model. All three turn on the same feature, fast mode, which works only on the models and platforms that support it and costs more than standard speed.